P1 and P2 are the two lower requirement tiers in the write-spec skill of Anthropic's product-management plugin, standing for Nice-to-Have and Future Considerations. The skill says P1s should be things the team is confident it will build soon, not a wish list. It describes P2s as "architectural insurance", since they guide design decisions even though the team is not building them now.